**The right spelling for turning off web fetching**

A security engineer on a third-party (3P) deployment of Claude Desktop wants to stop Claude from fetching web pages. She types `web_fetch` into the list of tools to disable, and she wonders whether people need to close their open conversations.

The list is `disabledBuiltinTools`, and the correct name is `WebFetch`. Claude Desktop v2.37337.1 (2026-10-13) added a configuration warning for an entry spelled with underscores or hyphens, such as `web_fetch`, and the warning gives the correct name. She replaces her entry with `WebFetch`.

The same release answered her second question. A `WebFetch` or bare `Bash` entry added by device management began to apply to Cowork and Chat conversations that were already open, so pushing the corrected entry through device management reaches those conversations.